All the operations manager at a bike-rental company wants is a single number on a metrics panel: how many Claude security controls are failing. The developer guesses at a short summary URL, then tries adding a filter to the query string and receives a 400.

Neither route exists. In Claude Platform's Compliance API, the Security posture endpoint, `GET /v1/compliance/organizations/{organization_id}/security_posture`, has no subresources, whether for a summary or for a single control, and it answers any query parameter with a 400. Every call returns the organization's whole `controls` array, which is never empty.

The count has to be computed on the client from each control's `rating`, the field that holds its result. In Python, with the response parsed into `posture`:

```python
failing = sum(1 for c in posture["controls"] if c["rating"] == "failed")
```

Picking out one control works the same way, by matching its `id`.